Lena handles marketing operations for a museum and wants a campaign report from Claude on the first of each month without having to ask for it. She has never set up anything recurring in Claude.

A scheduled task, which is work that Claude runs on a regular schedule, is the feature for this. Lena describes the task and how often it should run. She reviews what Claude proposes, then clicks Schedule.

Claude may not propose a schedule. In that case she opens Scheduled, clicks New task, and then clicks Create with Claude.

After the task exists, Lena opens it and checks its approval mode. Scheduled tasks have their own mode, and a new one may be set to act without asking. She also checks each month's numbers against the reports before presenting them.